**Q: What exactly makes a setting "effective" in the Compliance API's effective organization settings endpoint?**

"Effective" means enforced. Before returning a value for a linked organization, the endpoint applies four things:

1. Regulatory restrictions, with HIPAA as one example.
2. Feature-availability rules.
3. Defaults for the organization's type.
4. Dependencies between features.

The output is the resolved state after those are taken into account, and it is not the last-stored configuration. A returned value can therefore disagree with what an administrator entered. One inter-feature dependency shows the idea: `code_execution_network_egress_enabled` comes back `false` whenever code execution is off. When you compare the response against an administrator's notes, read the response as what the organization is actually subject to.